**Why chunking decides the quality of a RAG pipeline**

Retrieval Augmented Generation (RAG) answers a question by finding relevant pieces of source documents and placing them in the prompt next to the user's question. Those pieces have to be produced first, and the process of breaking documents into them is called text chunking. The Claude Academy course "Claude with Amazon Bedrock" ranks chunking among the most critical steps in building such a pipeline. When the split is poor, irrelevant context lands in the prompt and the answer can be completely wrong. A good chunk holds together in meaning (semantic coherence) and supplies useful context when it is retrieved.

One report shows the risk. It contains a medical research section and a software engineering section, and a user asks, "How many bugs did engineers fix this year?" The medical section happens to use the word "bug" in another sense. With badly formed chunks, the medical text is the one retrieved, although the question concerns software.

Three main approaches exist for dividing text:

- **Size-based chunking** cuts the text into strings of equal length.
- **Structure-based chunking** follows the layout of the document, such as its headers, paragraphs or sections.
- **Semantic-based chunking** applies NLP (natural language processing) techniques to group sentences or sections that are related.

The third approach differs from the others in what it examines. Size and structure are visible on the surface of a document, whereas semantic-based chunking groups text by how related it is. That work is costly, and in return the resulting chunks are more relevant.